An engineer interviewing at a healthcare startup assumes the job means building a chat window that answers questions. Reading about Zingage beforehand, he finds that the stakes are different.

Zingage is an AI agent platform for home-based care that uses Claude as its reasoning layer. According to Anthropic's case study, the platform handles protected health information, operates under HIPAA requirements, and takes irreversible actions in production systems. Those actions include updating medical records, committing caregivers to shifts, and flagging potential abuse incidents. The study calls this a zero-defect environment and says that healthcare raised the bar for what Zingage needed from its underlying model. CEO Victor Hunt described the distinction directly: "We're not integrating a chatbot. We're deploying agents that take consequential action in production systems."